**Q: Could someone show me a full structured output call in the Anthropic Ruby SDK, from request to Ruby object?**

Define a class that inherits from `Anthropic::BaseModel`, pass it to `messages.create` under `output_config`, and call `parsed_output` on the message that comes back.

```ruby
class FamousNumber < Anthropic::BaseModel
  required :value, Float
end

class Output < Anthropic::BaseModel
  required :numbers, Anthropic::ArrayOf[FamousNumber], min_length: 3, max_length: 5
end

message = anthropic.messages.create(
  model: "claude-sonnet-5-6",
  max_tokens: 1024,
  messages: [{role: "user", content: "give me some famous numbers"}],
  output_config: {format: Output}
)

message.parsed_output
```

The request has the usual `model`, `max_tokens` and `messages`, and `output_config: {format: Output}` is the one addition. The last line returns an instance of `Output`, with its `numbers` field holding `FamousNumber` objects. `parsed_output` can also return `nil`, so allow for that before reading fields.